`output_dimension` is the Voyage AI parameter that returns shorter embedding vectors directly from the API, as in `output_dimension=256`. It applies to models that support multiple output dimensions. Such models generate Matryoshka embeddings, in which a single vector holds coarse-to-fine representations. `voyage-code-4` is one example, with a default of 1024 dimensions. In Python with the `voyageai` package:

```python
import voyageai

vo = voyageai.Client()
embd = vo.embed(
    ["Sample text 1"], model="voyage-code-4", input_type="document", output_dimension=256
).embeddings
```